**Q: If Claude makes me an interactive chart with chartkit's write_html, I believe the file still opens with no internet connection. Correct?**

Correct. In the graphing skill of Anthropic's claude-tag-data-viz plugin, `write_html(out, data, component_js, title, bg, font)` produces a self-contained interactive page. It inlines React, ReactDOM, react-is and Recharts from `third_party/`, so the file opens offline. The JavaScript component passed as `component_js` reads its data from `window.__CHART_DATA__` and renders into `#root`. With chartkit imported as `ck` and the component's code stored in a Python string named `component`, the call looks like this:

```python
ck.write_html("out/report.html", data, component, title="What the chart shows")
```